An IT administrator at a federal agency supports engineers who use AI heavily and office staff who use it now and then. She would like different limits for the two groups, a view of who is consuming what, and some warning before the funds run out.

Claude for Government, Anthropic's platform for federal and state agencies, gives administrators all three. She defines user tiers, with spend limits and model limits set per group, so the engineers and the office staff can sit in separate tiers. She tracks usage by user and by model. She also gets burndown alerts, which are warnings that arrive before a balance runs low. The balance matters because agencies pay for usage in fixed increments under a hard not-to-exceed cap.